The `model` field on a `results.jsonl` row, in the `/claude-api build-eval` workflow, is taken from the API response, not from the runner's config. The runner should assert on it, failing the attempt loudly when it differs from the requested Claude model beyond documented alias-to-snapshot resolution. A silent substitution, such as a provider fallback or capacity reroute, invalidates the comparison. Because silent fallback may not appear in response fields at all, cross-check the aggregate against the provider's usage or billing records where they are exposed.